A finance lead at a carbon removal startup is tired of waiting months for audits before she can book a sale. She wants to know whether any similar company has shortened that wait.

Anthropic's case study on Charm Industrial reports one. Charm built an automated verification system using Claude, and the case study says it cut carbon credit verification time from 3-6 months to days. A carbon removal credit is a verified certificate for one ton of CO₂ permanently removed. Under the old audit schedule, January's work earned nothing until mid-year. With audits done in days, the case study says, Charm gained faster revenue recognition and improved cash flow. It describes verification as one of Charm's most pressing operational challenges.